# Briefing: Peak-to-Gene Linking After MultiVI

**Purpose.** Peak-to-gene linking connects ATAC peaks to nearby genes in order to identify regulatory relationships. The MultiVI reference in the scvi-tools skill of the bio-research plugin (anthropics/knowledge-work-plugins) describes the method as correlating peak accessibility with gene expression for peaks located near gene promoters. MultiVI is a deep generative model for multiome data, meaning RNA-seq and ATAC-seq from the same cells.

**Inputs.** The reference's `link_peaks_to_genes` function expects a trained MULTIVI model and a MuData object with the multiome data. Those are the two objects returned by the reference's complete pipeline, `analyze_multiome(adata_rna, adata_atac, batch_key=None, n_top_genes=4000, n_top_peaks=50000, n_latent=20, max_epochs=300)`, which takes RNA counts and ATAC peaks as AnnData objects and finishes with `return mdata, model`.

**Distance rule.** The `distance_threshold` parameter sets the maximum distance in base pairs at which a peak may be linked to a gene. The default is 100,000 bp.

**Code, with the docstring omitted:**

```python
def link_peaks_to_genes(model, mdata, distance_threshold=100000):
    # Get imputed values
    rna_imputed = model.get_normalized_expression()
    atac_imputed = model.get_accessibility_estimates()

    # Correlate peak accessibility with gene expression
    # for peaks near gene promoters
    # ... (requires genomic coordinates)

    return peak_gene_links
```

The values to be correlated are imputed by the model: `model.get_normalized_expression()` supplies RNA expression, and `model.get_accessibility_estimates()` supplies ATAC accessibility.

**Status.** The function is a sketch and not a working implementation. It is meant to return a DataFrame of peak-gene links, but the correlation step exists only as a comment, and completing it requires genomic coordinates.